Kwame, a computer science student, is writing a validator for commands that add a line to a stored file. Used to counting from zero, he is unsure whether line 0 should pass.

It should not. In the beta Messages API of the Claude Platform, the memory tool's `insert` command, `BetaMemoryTool20250818InsertCommand`, has an `insert_line` field with a minimum of 1. That number is the line where the text should be inserted. The other two fields are strings: `insert_text`, the text to insert at the specified line, and `path`, the file where it should be inserted.

```json
{
  "command": "insert",
  "path": "<path to the file>",
  "insert_line": 1,
  "insert_text": "Read chapter 4 first."
}
```

Kwame's validator accepts `insert_line` values of 1 or more and rejects 0.